In the Anthropic Python SDK, `client.files.upload()` accepts its `file` argument in any of three forms. The first is a `PathLike` object, for example a `pathlib.Path`. The second is a `BinaryIO` file-like object. The third is a tuple of three items whose order is fixed as `(filename, content, content_type)`: the name first, the data second, the content type last.

```python
from anthropic import Anthropic

client = Anthropic()

client.files.upload(
    file=("notes.txt", b"meeting notes", "text/plain"),
)
```

Here `"notes.txt"` fills the `filename` position, `b"meeting notes"` is the `content`, and `"text/plain"` is the `content_type`.